**Inference hooks integration, defined**

"Inference hooks integration" refers to building an AI security server, the service that Inference hooks call to get an allow or deny verdict on checked content before Claude processes it. The finished server is exposed as an HTTPS endpoint that accepts verdict requests. It needs an `https://` URL on port 443, a publicly routable host, and reachability without redirects. Reverse-tunnel hosts such as ngrok are unsupported, since Anthropic's network policy blocks them. Inference hooks are offered to Claude Enterprise organizations only.